A developer at a logistics company is loading months of past Claude activity into a data warehouse. Her script sometimes loses its position and starts over. The Compliance API Activity Feed, a newest-first record of activity across an organization, supports a backfill loop built on a cursor, an opaque string that marks a position in the results.

```text
cursor = stored_cursor
loop:
  if cursor is not null:
    page = GET /v1/compliance/activities?after_id={cursor}&limit=100
  else:
    page = GET /v1/compliance/activities?limit=100
  store(page.data)
  if page.last_id is not null:
    cursor = page.last_id
  if not page.has_more: break
persist(cursor)
```

In this pseudocode, a run with no saved cursor omits `after_id`. Each page's `data` is stored before the cursor moves, and a null `last_id` never overwrites a good cursor. The exit test is `has_more` being false. The cursor is persisted after the loop finishes, when every page it covers has been stored.